# Troubleshooting: checking an Archive Session request on Google Cloud (Anthropic managed)

**Situation.** A curl call meant to archive a Managed Agents session (beta) on Google Cloud (Anthropic managed) does not return the session object. Compare it with the reference request:

```bash
curl https://claude.googleapis.com/v1/projects/$ANTHROPIC_GOOGLE_CLOUD_PROJECT/locations/global/workspaces/$ANTHROPIC_GOOGLE_CLOUD_WORKSPACE_ID/invoke/v1/sessions/$SESSION_ID/archive \
    -X POST \
    -H 'Content-Length: 0' \
    -H 'anthropic-version: 2026-10-21' \
    -H 'anthropic-beta: managed-agents-2026-04-01' \
    -H "Authorization: Bearer $(gcloud auth application-default print-access-token)"
```

**Check the method.** Archive Session is a POST operation, written generally as `POST /v1/sessions/{session_id}/archive`. Confirm that `-X POST` is present.

**Check the URL.** The host is `claude.googleapis.com`. The path names the project, then `locations/global`, then the workspace, then `invoke`, and only after that the general session path. As a result `v1` occurs twice. Confirm that all three variables are set, including `SESSION_ID`, which fills the string parameter `session_id`.

**Check the credential.** The bearer token is the output of `gcloud auth application-default print-access-token`. The header uses double quotes so that the shell runs the command.

**Check the empty body.** The request has no payload and sends `Content-Length: 0`.

**Check the Anthropic headers.** The endpoint defines `anthropic-version` and `anthropic-workspace-id` as optional strings and `anthropic-beta` as an optional array of AnthropicBeta values. The Google Cloud reference request sends the version and beta headers. It omits `anthropic-workspace-id`, and the workspace ID is in the URL.